**Q: Our team runs searches against real Glean in one place and a Glean-compatible backend in another. Which fields can a structured search filter safely target on both?**

The safe one is `datasource`. A structured filter in a Glean search request is a FacetFilter, an entry in `requestOptions.facetFilters`, and its `fieldName` names the facet to filter on. The enterprise-search skill's API reference in anthropics/claude-tag-plugins describes `datasource` as universally supported. Real Glean also supports `type`, `tag`, `author`, `last_updated_at` and datasource-specific facets, but the reference attributes those to real Glean rather than to every backend. A filter that works on both of your systems looks like this:

```json
{"fieldName": "datasource",
 "values": [{"value": "confluence", "relationType": "EQUALS"}]}
```